**Showing output while Claude is still generating (C#)**

*Is there a stream flag on `Messages.Create`? I need partial output early.*

In the Anthropic C# SDK, streaming is done through a separate method. Call `client.Messages.CreateStreaming` with your `MessageCreateParams` and consume the result with `await foreach`:

```csharp
MessageCreateParams parameters = new()
{
    MaxTokens = 1024,
    Messages = [new UserMessageParam { Content = "Hello, Claude" }],
    Model = Model.ClaudeOpus5_6,
};

await foreach (var message in client.Messages.CreateStreaming(parameters))
{
    Console.WriteLine(message);
}
```

`client` is an `AnthropicClient`. The loop body runs once per chunk, as soon as that chunk arrives, so your code can act on the early pieces without waiting for the whole response. `client.Messages.Create`, by contrast, returns the full message.